An older release that Anthropic no longer makes available for download can't serve as the target when undoing an update to the self-hosted Agent Proxy in Claude Code. Timing matters on a VM: have the earlier version fetched before the running proxy is stopped, unless a copy already remains on that machine. Pods behave differently, since each one fetches the proxy at startup. This availability rule is the version limit on an Agent Proxy rollback.